**What a workspace rate limit override can contain**

Claude Platform's Rate Limits API, part of the Admin API, organizes limits into rate limit groups. Each group has a `group.type`, and each limit inside it has a limiter type, the quantity being measured. A workspace override replaces the value that a workspace would otherwise inherit from its organization. Overrides are written through the Set Workspace Rate Limits endpoint, which is not available on Claude Platform on AWS.

The group's type decides which limiter types accept a value:

| `group.type` | Settable limiter types |
|---|---|
| `model_group` | `requests_per_minute`, `input_tokens_per_minute`, `output_tokens_per_minute`, `input_tokens_per_minute_cache_aware`, `tokens_per_minute`, `tokens_per_day` |
| `web_search` | `tool_uses_per_second` only |
| `batch` | `requests_per_minute` only |

Model groups take two further types for fast mode, provided the list endpoints show them for your organization. `fast_itpmca` counts input tokens per minute in a cache-aware way, and `fast_otpm` counts output tokens per minute.

Clearing, done by sending a `value` of `null`, follows a looser rule than setting. Every type named above, including the fast mode pair, can be cleared on a `model_group`, a `web_search` group or a `batch` group.

What can be read is broader than what can be written. A list response may contain a type such as `enqueued_batch_requests`, and putting that type into an update request produces a 400 error.

An override also cannot lift a workspace past its organization. A value higher than the organization's limit for the same limiter type is stored as sent, yet the smaller of the two numbers is the one enforced. The response reports the organization's number in `org_limit`, so you can compare it with `value` to learn which one applies.